**A 20-employee loop counts as 20 tool calls**

One script that looks up expenses for 20 employees makes 20 tool calls, and each of them counts separately toward Claude API rate limits. Running them inside a single code execution does not merge them for counting purposes, and the limits involved are the same ones that govern ordinary tool calls. The feature behind such scripts is programmatic tool calling, which requires the code execution tool at `code_execution_20260120` or a newer version.